Flipping through a nearly finished bank pitch, a presentation designer notices that the company's brand mark is larger on some slides than on others and covers part of a chart on one. He wants to know what standard an automatically populated deck is supposed to meet.

Three placement rules appear in the pitch-deck skill of Anthropic's anthropics/financial-services repository, the skill that fills investment banking PowerPoint templates with source data. The logo is typically positioned top-right. It keeps a consistent size across slides. It must not overlap content.

By these rules, both things the designer found are faults: the varying size breaks consistency, and the covered chart breaks the overlap rule. The top-right position is described as typical, while the ban on overlap is stated with "must not." Before delivery, the skill's quality checklist has Claude confirm that the logo is present and correctly positioned.